**Comparison: Response Deadlines for Data Subject Requests**

The time allowed for answering a data subject request, which is an individual's request about their own personal data, depends on the governing law. The compliance-check skill in Anthropic's Legal Productivity Plugin compares four regimes:

| Regulation | Initial acknowledgment | Substantive response | Extension |
|---|---|---|---|
| GDPR | Not specified; best practice is promptly | 30 days | +60 days, with notice |
| UK GDPR | Not specified; best practice is promptly | 30 days | +60 days, with notice |
| CCPA/CPRA | 10 business days | 45 calendar days | +45 days, with notice |
| LGPD (Brazil) | Not specified | 15 days | Limited extensions |

GDPR, the General Data Protection Regulation, and UK GDPR, its post-Brexit UK version, have identical rows. CCPA/CPRA is the only entry with a fixed acknowledgment deadline, and its two clocks use different units: business days for the acknowledgment and calendar days for the response. Brazil's LGPD allows the shortest period, half of GDPR's, and the skill gives no number for its extensions beyond calling them limited. The longest stated extension, 60 days, belongs to the two GDPR regimes, while CCPA/CPRA has the longest base period.

Choosing the right row requires identifying the applicable law first. For that, the skill asks where the data subject is located and which laws reach the organization through its presence and activities, and then what specific requirements and timelines those laws set. More than one regulation can apply.

These figures are the skill's summary and are not legal advice. The skill warns that regulatory requirements change frequently and that current requirements should always be verified with authoritative sources.